**What should a first tracing run with the Anthropic Python SDK print?**

Expect exactly one OpenTelemetry span on the console when a short script sends one "Hello, Claude" message to `claude-opus-5-6`. No observability platform is involved yet. The script registers a tracer provider (the object that creates spans and forwards them to an exporter) set up to print, then uses a bare `Anthropic()` client:

```python
from anthropic import Anthropic
from opentelemetry import trace
from opentelemetry.sdk.trace import TracerProvider
from opentelemetry.sdk.trace.export import ConsoleSpanExporter, SimpleSpanProcessor

provider = TracerProvider()
provider.add_span_processor(SimpleSpanProcessor(ConsoleSpanExporter()))
trace.set_tracer_provider(provider)

client = Anthropic()
client.messages.create(
    model="claude-opus-5-6",
    max_tokens=1024,
    messages=[{"role": "user", "content": "Hello, Claude"}],
)
```

The printed span is called `anthropic.messages.create`.